**Emailed link or outside identity provider?**

Someone who reached their Claude account through Microsoft, Apple, Google, or single sign-on is reported as `fed` to an app using signing in with Claude (in beta). Someone who used an organization invite link, a sign-in code, or an emailed sign-in link is reported as `otp`. The answer arrives in the ID token as a one-element array rather than a plain string, and it is missing when neither description applies. The claim that carries it is `amr`.